**Troubleshooting: the token count passes the threshold but nothing is summarized**

*Symptom.* A monitoring job written with the Python SDK counts the tokens of a long `claude-opus-5-6` conversation. The chat requests use threshold compaction (beta, header `compact-2026-01-12`) with `"trigger": {"type": "input_tokens", "value": 100000}` in the `compact_20260112` edit, so older context should be summarized at 100,000 input tokens. The job reports a number above that, and repeating the count does not shrink it.

*Cause.* The token counting endpoint, `/v1/messages/count_tokens`, does not start compactions, even when its request includes the edit. It only applies `compaction` blocks, the summaries from earlier compactions, that are already present in the prompt. The `trigger` takes effect on ordinary message requests, where the API writes the summary partway through once the threshold is reached.

*Resolution.* Treat the count as a measurement, and let the next chat request do the compacting. Once its response has been added to `messages`, count again:

```python
result = client.beta.messages.count_tokens(
    betas=["compact-2026-01-12"],
    model="claude-opus-5-6",
    messages=messages,
    context_management={"edits": [{"type": "compact_20260112"}]},
)
print(f"Now: {result.input_tokens}")
print(f"Originally: {result.context_management.original_input_tokens}")
```

*Reading the result.* The effective, current size is `input_tokens`, and `context_management.original_input_tokens` gives the original size. Make sure the `messages` passed to the count actually contain the `compaction` block, since the endpoint can apply only what the prompt includes. Appending the whole `response.content` as the assistant message puts it there.